Client and agent software can run parsers on hostile input before the user opens anything: receiving a message, auto-decoding media, generating previews and syncing in the background all do it. Network daemons differ, since every one of their remote paths is 0-click, needing no victim action. To capture code that executes on mere receipt of attacker-controlled input, which separates paths in client and agent programs, the Early Reachability Audit of the Claude Security plugin defines the interaction boundary.